**My UI prints brackets instead of Claude's answer**

*I render the `content` field from the Claude Messages API directly and see `[{"type": "text", ...}]` on screen. I sent plain text, so why isn't plain text coming back?*

Requests and responses treat `content` differently. When you send a message, `content` may be either a plain string or an array of blocks. What comes back is an array of blocks, regardless of which form you sent:

```json
"content": [
  {
    "type": "text",
    "text": "Hello!"
  }
]
```

To display the answer, read the `text` value of blocks whose `type` is `"text"`. Check the type first, since the array can also hold `thinking` and `tool_use` blocks. Because requests accept arrays too, the response's `content` can go back unchanged as the `assistant` message in your next call.